# Two ways to bring a CA to an MCP tunnel, compared

Both own-certificate options for a Claude Enterprise MCP tunnel on Docker Compose have you create a certificate authority (CA) for the tunnel's proxy. They differ in how the CA is made and what you maintain.

**How the CA is made.** For "Your own CA", you run `openssl req -x509` under `umask 077` in a new, empty directory. It uses the EC curve `secp384r1`, `-sha384`, `-days 1825`, `CN=MCP Tunnel CA` and `CA:TRUE,pathlen:0`, and it outputs `ca.key` and `ca.crt`. For "Your own server certificate", you create a self-signed root in your certificate system that meets all the CA certificate requirements, and save it as `ca.crt`. You then issue `tls.crt` and `tls.key` directly from it, meeting all the server certificate requirements.

**Why it serves only the tunnel.** In the first option the key is in the deployment, readable by anyone who can read `data/` (or the namespace's Secrets on Kubernetes), so the company CA stays out. In the second, a connect token holder who can get a certificate for your tunnel domain from the CA can impersonate your proxy.

**What expires.** The openssl CA lasts 5 years and is due for replacement more than 90 days before expiry. With your own server certificate, there is no setup component or renewal job, and renewing the certificate in time is your task.

**Reuse under "Your own CA".** A CA that you already created for this option can be reused, as when several clusters share it, if it is active on the tunnel and setup hasn't refused it. Use its `ca.crt` and `ca.key`, skip creating and adding a CA, and delete your working `ca.key` after setup.